**Canvas API in the Zoom Video SDK for Windows**

The Canvas API is one of two ways to render video in the Zoom Video SDK for Windows. With it, the SDK draws directly to the application's HWND (its window handle), so no YUV conversion is needed. The Zoom plugin's video-sdk/windows skill recommends it for most use cases and credits it with hardware-accelerated rendering, no artifacts, simple code, better performance, automatic scaling when the window is resized, and built-in aspect ratio handling.